**Class or raw schema: describing a response format in Ruby**

A developer using the Anthropic Ruby SDK may have the desired shape of Claude's answer as a Ruby class or as a plain JSON schema, and structured outputs support both. A class that inherits from `Anthropic::BaseModel` goes in as the value of `format`. A raw schema is wrapped in a hash whose `type` is `:json_schema` and whose `schema` key holds the schema. Either way, the hash containing `format` is what you hand to the `output_config` parameter.

```ruby
output_config: {format: {type: :json_schema, schema: {...}}}  # raw schema; {...} is your schema
output_config: {format: MyModel}                              # BaseModel subclass
```